`allowed_domains` and `blocked_domains` in Claude Managed Agents take ASCII domains only. The two fields restrict which hosts the `web_search` and `web_fetch` tools can reach, and in Managed Agents the feature is in beta. The Messages API uses the same field names but treats characters differently: it accepts Unicode entries, although it recommends against them.